Ravi builds internal tools at a small game studio whose account is a Claude Platform (Claude Console) organization. A friend at a larger firm described a script that uploads bundles of skills and commands for all staff, and Ravi has spent an afternoon planning the same automation.

What his friend uses is the Claude Plugins API, specifically Create Plugin (`POST /v1/organizations/plugins`), and Ravi's organization is not eligible for it. The Plugins API is available to Claude Enterprise organizations only. Claude Platform (Claude Console) organizations are excluded, and so are organizations with HIPAA readiness enabled. The restriction covers the whole Plugins API, not only the create call. Before writing any upload code, a developer should confirm two things: that the organization is a Claude Enterprise organization, and that HIPAA readiness is not enabled on it.